**Q: Can I turn on Claude Code's sandbox auto-allow from config instead of the `/sandbox` menu?**

You can. In a Claude Code settings file, set two keys to `true`: `sandbox.enabled` and `sandbox.autoAllowBashIfSandboxed`. Set both of them. Together they replace the interactive route of running `/sandbox` and choosing auto-allow.

This turns on the built-in Bash sandbox, which limits what shell commands can reach and is available on macOS, Linux, and WSL2. It pairs with Manual mode (`claude --permission-mode default`) when you want to iterate locally with fewer permission prompts and no classifier model reviewing actions. Expect an occasional approval request anyway, because some commands still prompt in auto-allow mode.